**The general advice on Claude refusals and fallback seems to disagree with what I read about Resumable Messages. Which one wins for my requests?**

It depends on whether the request enables Resumable Messages, the Claude API beta that uses the header `resumption-2026-10-08`. If it does, the refusal rules specific to Resumable Messages apply in two situations: when the response ends at a `refusal` stop, and when the request uses server-side fallback. Wherever those rules differ from the general refusals and fallback rules, the Resumable Messages version takes precedence.

One concrete difference is the token. With Resumable Messages enabled, a retry on another model uses the resumption token from `stop_details.resumption` in place of the fallback credit token, and receives the same credit.